**Q: After I send `user.interrupt` to a Claude Managed Agents session, I figured the agent reads it like a chat message and works out that it should change course. Is that how it goes?**

It doesn't read it. The interrupt halts the agent partway through its task, and the agent never sees that event as a message. To redirect the work, send a follow-up `user` event that says what to do instead.

Suppose a user types "stop, look at the CONTRIBUTING guide instead". Your client would send `user.interrupt` to halt the current task and then send a `user.message` carrying the new instruction about the guide.